**Q: I just made an artifact in a Claude chat. Can my coworkers already see it? I also can't find any sharing controls in the Claude app on my iPhone.**

Nobody else can see it yet. A Claude artifact is private to the person who made it, whether it came from a chat, a template, or Claude Code, and it stays that way until you choose to share it.

The controls are missing on your phone because sharing settings can't be changed in Claude for iOS or Claude for Android. Open the artifact in Claude on the web or in Claude Desktop, and change who has access from there.